**Q: I'm writing a logging wrapper around the Anthropic Rust SDK. Which HTTP requests do the Claude Tag bundle methods send, and is update a PUT or a PATCH?**

Update is neither; it is a `POST`. On the beta resource `client.beta().organization().claude_tag().bundles()`, `create(BundleCreateParams)` sends `POST /v1/organizations/claude_tag/bundles`. For an existing bundle the path is `/v1/organizations/claude_tag/bundles/{bundle_id}`, where `retrieve(BundleRetrieveParams)` uses `GET` and `update(BundleUpdateParams)` uses `POST`. Awaiting any of those three returns a `BetaClaudeTagBundle`. The remaining method, `list(BundleListParams)`, sends `GET /v1/organizations/claude_tag/bundles` and returns `Page<BetaClaudeTagBundle>`. Your wrapper can tell the two `POST` calls apart by whether the path ends in a bundle ID.